**Connecting a first payments project to Claude**

Priya has just joined a small online furniture shop as its second engineer, and her first ticket says to connect the shop's system to Airwallex. She already works through problems with Claude and wonders whether Claude can be linked to Airwallex directly.

The Claude marketplace lists a connector for this purpose, named Airwallex Developer. Its one-line description reads "Integrate with the Airwallex Platform using Claude". It is a Model Context Protocol (MCP) server, and it is meant for developers who are building an Airwallex integration.

To set it up, Priya opens the listing at https://claude.com/marketplace/plugins/airwallex-connector and selects "Add to Claude", which opens in a new tab. The listing tells developers to use their sandbox credentials to get started.